**Q: What did the grader's output look like in the Claude Cookbook RAG guide's end-to-end eval? I want to copy the format for my own pipeline.**

In the recorded run of the "Retrieval augmented generation" guide (published July 2, 2024), Claude 3.5 Sonnet acted as the judge for answers generated by Claude 3 Haiku. For each question, it compared the pipeline's Generated Answer with a reference called the Correct Answer. Its verdict came back inside `<content>` tags, with an `<explanation>` first and a true or false `<is_correct>` flag after it:

```xml
<content>
<explanation>The Generated Answer is correct. It captures both key points from the Correct Answer...</explanation>
<is_correct>true</is_correct>
</content>
```

A failing answer had the same structure and ended with `<is_correct>false</is_correct>`.